Support contacts, on Claude Enterprise plans, are members who can reach human support without holding an Owner role. Primary Owners and Owners designate them. A designated support contact has the option to wait for a human when chatting with Fin, Anthropic's AI support agent. By default, Admins and Owners keep human support access. For other members, Fin handles the conversation, and if escalation is needed, a Primary Owner, Owner or designated support contact can reach out on their behalf.